**What can go in a managed agent's `model` field besides the model ID?**

Three settings, in Claude Managed Agents (beta). `effort` sets the model's effort level. `speed` set to `"fast"` runs the model in fast mode, at premium prices. `inference_geo` pins where inference runs.

An update to a new model replaces the whole `model` value and resets each setting that it leaves out. Retrieve the agent first to see its current settings, then resend the ones that you want to keep. In Python, with `agent` as the retrieved agent:

```python
updated_agent = client.beta.agents.update(
    agent.id,
    version=agent.version,
    model={
        "id": "claude-opus-5-6",
        "effort": "medium",
        "inference_geo": "us",
    },
)
```

To keep fast mode on a model that supports it, also set `speed` to `"fast"`. An unsupported setting returns a 400 error.